A university's course-advising app, written in Ruby, calls `client.beta.messages.thread(...)` so that long advising chats send only new messages. The installed Anthropic SDK has no such method.

The cause to check is the SDK release. Message threads are a Messages API beta, and three pieces of SDK support require a minimum version: the thread helper, the `thread` request parameter and the tool runner's `thread` option.

| SDK | Minimum release |
| --- | --- |
| Ruby | 2.2.0 |
| Python `anthropic` | 2.2.0 |
| Go `github.com/anthropics/anthropic-sdk-go/v2` | v2.2.0 |
| TypeScript `@anthropic-ai/sdk` | 1.2.0 |
| PHP | 1.2.0 |
| Java | 3.2.0 |
| C# `Anthropic` | 13.2.0 |

Moving the advising app to Ruby 2.2.0 of the SDK or later provides the helper, whose turns are sent with `thread.send_message({...})`. Rust is the exception among the SDKs: it accepts the `thread` parameter but ships no helper.